`sub` stays the same when a Sign in with Claude (beta) app moves to RS256, and refresh tokens are not revoked. What does change is the signature algorithm, for sign-ins and refreshes alike. The move can be undone: in the Claude Console, setting the app's **ID token signing algorithm** to **ES256** returns it to Anthropic's default algorithm.